Word reaches a drug sponsor that a trial participant nearly died from a reaction suspected to be caused by the study drug, one that was not listed in the investigator brochure. The head of regulatory operations asks whether the familiar 15-day window is the deadline.

A shorter deadline applies. The FDA clinical protocol template in Anthropic's clinical-trial-protocol skill quotes 21 CFR 312.32(c)(2): "the sponsor must also notify FDA of any unexpected fatal or life-threatening suspected adverse reaction as soon as possible but in no case later than 7 calendar days after the sponsor's initial receipt of the information." The starting point differs too. The 15 calendar days of 312.32(c)(1) run from the sponsor's determination that information qualifies for reporting, while these 7 calendar days run from initial receipt. He counts from the day the company first received the information and notifies FDA as soon as possible.